`/meetings/{meetingId}/survey` is the one path in the Surveys tag of the Zoom Meetings API, and the HTTP method selects the action. GET retrieves the meeting survey, PATCH updates it and DELETE removes it. The Zoom plugin for Claude, found in anthropics/knowledge-work-plugins, lists these three operations in its Meetings reference, where paths are relative to `https://api.zoom.us/v2`.

```text
GET    /meetings/{meetingId}/survey  meetingSurveyGet
PATCH  /meetings/{meetingId}/survey  meetingSurveyUpdate
DELETE /meetings/{meetingId}/survey  meetingSurveyDelete
```